**Making `/cost` agree with a gateway's spend meter**

An organization running a Claude apps gateway may want the costs developers see in Claude Code to line up with what the gateway's spend meter records. From Claude Code 2.1.268 onward, the gateway's rates reach signed-in clients by way of managed settings, which brings both `/cost` output and telemetry into agreement with the meter. What turns this on is setting `pricing:` in the gateway's configuration file, `gateway.yaml`.